`Anthropic(open_telemetry=False)` builds a client of the Anthropic Python SDK with OpenTelemetry spans turned off. The `open_telemetry` option otherwise takes a dict of tracing settings; `False` is the value that disables spans. Its scope is the one client created this way, so other clients in the program are configured separately.

```python
from anthropic import Anthropic

quiet_client = Anthropic(open_telemetry=False)
message = quiet_client.messages.create(
    model="claude-opus-5-6",
    max_tokens=1024,
    messages=[{"role": "user", "content": "Hello, Claude"}],
)
```